**Since transcripts live in sessions, I take it the ZDR and HIPAA limits on Claude Managed Agents only touch `/v1/sessions`, and agent and environment calls are outside them?**

They reach further than that. The data handling status of Claude Managed Agents (beta) applies to three endpoints:

- `/v1/agents`
- `/v1/sessions`
- `/v1/environments`

For all three, the status has two parts. They are not eligible for zero data retention (ZDR), except for self-hosted Managed Agents under Legacy ZDR. They are also not eligible for HIPAA, which holds for every Managed Agents sub-feature, including vaults for per-user credentials. You are right about one detail: sessions are stateful resources, and their transcripts persist until you delete them.